**Telling why Claude Code in VS Code is taking time**

A wait in VS Code can come from an overloaded or silent server, a slow Stop hook, Claude Code still starting up, or Claude thinking. From December 1, 2026, each of these causes was stated on screen together with the time elapsed. The place to read them was the working line of the new look, which gained this information in Claude Code 2.1.334.